# Worked example: a support assistant on Claude Sonnet 5.5

A team builds a support assistant on the Claude API with Claude Sonnet 5.5 and a search tool. A customer asks what a service charges, and the assistant quotes an outdated fee without searching.

In chat and knowledge work, Claude Sonnet 5.5 sometimes relies on training knowledge where a web search would reveal that details have changed, such as what is allowed, required, or charged. Support and research products are the most exposed.

**Step 1.** The team reads its system prompt and finds "minimize tool calls." Language that discourages tools is removed first, so that line goes, as would "only use tools when strictly necessary."

**Step 2.** They add this instruction:

```text
Use the search tool to check specifics that may have changed since your training, such as what is allowed, required, or charged, even when you feel confident. For researched work such as a report or a comparison, gather current sources rather than writing from your training knowledge.
```

**Step 3.** During a long lookup, the model may need to ask which plan the customer has. For exact text of this sort, the team supplies a tool that messages the user and tells the model to use it only for such content, like questions and code snippets. They declare it in the opening request of each session, so the `tools` list never changes afterward.

**Step 4.** Customers also add details unprompted while the model is working. The harness delivers these words as a user turn: a text block following the last `tool_result` in the user message that carries the results. The words never go inside a `tool_result` block, where Claude Sonnet 5.5 most often mistakes them for injected instructions.